**Specification: a state machine for consuming Claude Messages API stream events**

This specification describes a consumer that reads the server-sent events of a streamed Messages API response directly. Amazon Bedrock's `bedrock-runtime` endpoint is out of scope: streaming is stable there, but it does not send plain server-sent events. Streaming is also stable on the Claude API, Amazon Bedrock, Microsoft Foundry, Claude Platform on AWS, and both the Google managed and Anthropic managed forms of Claude Models on Google Cloud.

**WAITING.** The first event of the flow is `message_start`. Store its `Message` object, whose `content` is empty, and move to BETWEEN.

**BETWEEN.** On `content_block_start`, record the block's `index`, which is its position in the final `content` array, and move to IN_BLOCK. On `message_delta`, move to CLOSING.

**IN_BLOCK.** Apply each `content_block_delta`. Zero deltas is a legal count, because some blocks arrive whole: server tool results such as `web_search_tool_result`, the `fallback` block of a server-side fallback, and `redacted_thinking` blocks unless the request asked for token estimates. On `content_block_stop`, return to BETWEEN.

*Guard on the stop event.* When the request enables Resumable Messages (in beta), `content_block_stop` can carry `incomplete: true`. Such a block is absent from the final `content`. Discard it without parsing its tool input and without waiting for its thinking signature.

**CLOSING.** Accept one or more `message_delta` events, each describing top-level changes to the final `Message`. The token counts in `usage` are cumulative, so overwrite the stored counts with each new value; summing them overstates usage. On `message_stop`, the stream is finished.